**`ANTHROPIC_AUTH_TOKEN` belongs in one shell**

`ANTHROPIC_AUTH_TOKEN` can hold the access token that a cURL request to the Claude API reads, such as a request creating a Claude Managed Agents (beta) session with file references in `metadata`. The variable has a side effect: it ranks above Workload Identity Federation settings, the configuration under which a workload trades its identity token for an access token. For that reason, define it only in the shell where the cURL command runs and leave it unset elsewhere.